**My understanding is that Anthropic's Java SDK v3 forces string checks on `_type()` to figure out which variant a union holds. True?**

No. A union, a class that holds one of several variant types, is still inspected the old way: its `is*()` methods, `as*()` methods and visitor do not change in v3 (Claude API version 2026-10-21), so keep using them.

What unions lose is on the construction side. When removing a one-value enum leaves a class with no required field, the union overload that accepted that enum disappears. `ofAlwaysAllow(type)` in the beta Managed Agents API is one example. Build the variant object directly:

```java
BetaManagedAgentsAlwaysAllowPolicy.builder().build();
```